**Who should be named on the application**

Sofia Petrova is a freelance data analyst who helps a university microbiology lab with machine learning. She would like free Claude API credits for their shared project and is unsure whether to present it as her own venture or as the lab's work.

Anthropic's AI for Science Program is designed for researchers attached to research institutions who work on high-impact scientific projects, with a particular focus on biology and life sciences. The evaluation also considers the team's credentials in two areas: its subject and AI.

Those criteria point toward an application built around the lab, which has the institutional attachment. On the application form, the details about the team should state the institution, the microbiologists' record in their field, and the AI experience that Sofia brings. Anthropic also weighs scientific merit, potential impact and technical feasibility.